# Incident review: 400 errors after a model swap in a ticket-triage service

**Background.** This illustrative service runs on the Claude API and adjusts effort between turns with per-message `effort`, a beta in which a system message carries `output_config`. It sends `mid-conversation-output-config-2026-07-01`.

**What happened.** The team routed simple tickets to Claude Haiku 5.5 with thinking `disabled`, and requests that used per-message `effort` returned a 400.

**Ruled out.** Access was not the cause, since on the Claude API and Google Cloud Vertex AI any organization that sends the header can use the beta. The model was supported too. The list is Claude Fable 5.2, Mythos 5.2, Fable 5.1, Mythos 5.1, Opus 5, Opus 5.6, Sonnet 5.6, Opus 5.5, Sonnet 5.5 and Haiku 5.5.

**Cause.** Claude Haiku 5.5 accepts per-message `effort` only while thinking is on. Claude Sonnet 5.5 has the same requirement, and there the 400 comes with `between_tools`.

**Fix.** Thinking was turned on for the Haiku 5.5 route.

**Follow-up for other platforms.** The beta exists on all five platforms, but coverage narrows on some:

- Claude Platform on AWS leaves out the Mythos models.
- Microsoft Foundry takes every listed model, with Claude Opus 5.6 and the Fable and Mythos models limited to Hosted on Anthropic deployments.
- Claude in Amazon Bedrock supports Claude Fable 5.1, Mythos 5.1 and Opus 5.5.
- Bedrock's InvokeModel API supports Claude Opus 5.6, Sonnet 5.6, Fable 5.2, Mythos 5.2, Fable 5.1 and Opus 5.5, with the beta value in the body's `anthropic_beta` array.

Claude Haiku 5.5 appears in neither Bedrock list, so this route could not move to Bedrock unchanged.